**`s3:x-amz-server-side-encryption-aws-kms-key-id`**

`s3:x-amz-server-side-encryption-aws-kms-key-id` is a condition on every `s3:PutObject` statement of the transcripts and review roles in the Amazon S3 Terraform setup file for Enterprise Frontier Safeguards (EFS). It must equal the full ARN of the bucket's KMS key, and its companion `s3:x-amz-server-side-encryption` must equal `aws:kms`.

```hcl
StringEquals = {
  "s3:x-amz-server-side-encryption"                = "aws:kms"
  "s3:x-amz-server-side-encryption-aws-kms-key-id" = aws_kms_key.retention.arn
}
```

Probe writes by the verify role are allowed without either condition.